# Before and After: Refactoring a Catalog Assistant's Prompt Builder

This Python function feeds a product catalog to Claude Opus 5.6 through the Claude API. It turns on prompt caching, yet repeated calls report `response.usage.cache_read_input_tokens` as zero.

```python
def ask(question):
    system = f"Request {uuid.uuid4()} at {datetime.now()}\n{json.dumps(catalog)}"
    response = client.messages.create(
        model="claude-opus-5-6",
        max_tokens=16000,
        cache_control={"type": "ephemeral"},
        system=system,
        messages=[{"role": "user", "content": question}],
    )
    return response.content[0].text
```

Caching is a prefix match: one changed byte invalidates everything after it. The system prompt above holds three silent invalidators, meaning details that alter the prefix unnoticed. They are the UUID, the `datetime.now()` timestamp and the unsorted `json.dumps()` output. A tool set that varies between requests is the other common cause.

The return line has a separate bug. Claude Opus 5.6 always thinks, so `response.content` can hold `"thinking"` blocks (read through `block.thinking`) beside `"text"` blocks (read through `block.text`). Code should select by `block.type` and not by position.

```python
SYSTEM = [{
    "type": "text",
    "text": json.dumps(catalog, sort_keys=True),
    "cache_control": {"type": "ephemeral"},
}]

def ask(question):
    response = client.messages.create(
        model="claude-opus-5-6",
        max_tokens=16000,
        system=SYSTEM,
        messages=[{"role": "user", "content": question}],
    )
    print(response.usage.cache_read_input_tokens)
    return next((b.text for b in response.content if b.type == "text"), "")
```

Three usage fields show whether the rewrite worked. Cache writes appear in `cache_creation_input_tokens` at roughly 1.25x cost. Hits appear in `cache_read_input_tokens`, billed at a lower rate that depends on the model. Anything uncached is counted in `input_tokens` at full cost.